**Code review question: a teammate's Python passes `"amount": "500"` when updating a Managed Agents budget. Did we just authorize five hundred dollars?**

You authorized $5. In Claude Managed Agents (beta), the budget amount is a whole number of US cents written as a string. The Python SDK call for changing a session's budget looks like this:

```python
updated_session = client.beta.sessions.update(
    session.id,
    budget={
        "type": "limit",
        "max_list_cost": {"amount": "500", "currency": "USD"},
    },
)
print(updated_session.budget.max_list_cost.amount)  # 500
```

The returned session exposes the new cap at `updated_session.budget.max_list_cost.amount`. Decimal forms such as `"25.00"` are rejected. The call works on a session that already has a budget, and the new cap must be strictly greater than the session's consumed list cost; otherwise it returns a 400 error.